**Can I use a `document` block for every file I upload to the Claude Files API?**

No. In a Messages API request, the kind of file decides which content block carries its `file_id`, and there are three choices:

| What you uploaded | MIME type | Block |
| --- | --- | --- |
| PDF | `application/pdf` | `document` |
| Plain text | `text/plain` | `document` |
| Image | `image/jpeg`, `image/png`, `image/gif`, `image/webp` | `image` |
| Dataset or other file | Varies | `container_upload` |

So `document` covers only PDFs and plain text, for text analysis and document processing. Pictures go in `image` blocks for visual tasks. A `container_upload` block sends the file to the code execution tool, and that is the route for data analysis and visualization.